**`ThemeSound`**

`ThemeSound` is the type, in the Claude Code mod types for your build, that defines the waves, fields, and ranges available for theme sound. A mod describes each sound as layers of tones and noise and passes the description as `sound` to `$.theme.set`. No audio file is involved: the Claude Desktop app generates the audio itself in the Code tab, on Claude Code v2.1.329 or later. One layer in JavaScript looks like this:

```javascript
{ wave: 'brown', drone: true, gain: 0.2 }
```